`org_work_across_apps_disabled` is a Claude Compliance API activity type recording that the organization's "Let Claude work across apps" setting was turned off. GET `/v1/compliance/activities` returns it as an `OrgWorkAcrossAppsDisabled` object. The object includes an `actor`, optional `id` and `created_at` strings, and the fields `current_value` and `previous_value`, each an optional boolean or null.